Kenji runs his Claude Agent SDK agent from `services/billing/` inside a monorepo. The team's shared procedures sit at the top of the repository, his personal ones are in his home directory, and he has started copying both into the service folder so the agent can find them.

If these are Agent Skills (`SKILL.md` files in their own directories) and he keeps the default `query()` options, the copying is unnecessary. By default the SDK loads the user and project setting sources, which makes skills available from `~/.claude/skills/`, from `<cwd>/.claude/skills/`, and from `.claude/skills/` in any parent directory of `<cwd>` up to the repository root. A `.claude/skills/` folder at the repository root is therefore found from `services/billing/`. If Kenji later sets `settingSources` explicitly, he needs `'project'` and `'user'` in it to keep both groups.